**How do I make the engagement brief run itself each cycle in Claude Cowork?**

Use a scheduled task. Either ask Claude to set one up or open Scheduled in the sidebar. A request to Claude can look like this:

```
Set up a scheduled task for every Monday at 9am: if a new export is in People/engagement-<quarter>, run /org-planning against it and write the People brief and action plan to that folder.
```

Here `/org-planning` is the Human Resources plugin skill, customized with your feedback. The task runs it against the newest survey export and writes the one-page People brief and 30-day action plans to that quarter's folder. The "if a new export" condition ties the weekly check to a fresh file arriving.